"Where do I even start?" asks a new hire told to measure a Claude-powered recipe-scaling feature in a bakery management tool.

The first job in building an eval (test inputs, a runner and a grader) is to find the entry point of the flow: the function, endpoint or script that takes a user input and produces the output that matters. Here it is the endpoint that receives a recipe and a batch size.

He reads enough of that code to write down five things:

- the model it calls
- the provider: first-party Anthropic API, Claude Platform on AWS, Amazon Bedrock, Vertex AI or Foundry
- the system prompt
- the tools
- the output form: text, JSON, a tool trajectory or a file

He then confirms with the feature's owner that this endpoint is what they both mean by "the app" for this flow.